**Loading the web SDK and passing it a key, campaign-first**

Before a page can use Zoom Virtual Agent campaign-first, it needs the web SDK loaded and an API key supplied. One script tag handles both jobs in the Zoom plugin's example from anthropics/knowledge-work-plugins:

```html
<script data-apikey="YOUR_API_KEY" src="https://us01ccistatic.zoom.us/us01cci/web-sdk/zcc-sdk.js"></script>
```

Here `src` points at the SDK file, and the key travels in the attribute named `data-apikey`. Your own key goes where the stand-in text `YOUR_API_KEY` appears.